An architect named Lucía likes the idea of having her daily update drafted from her Slack messages, but she wants to see it first, since a draft might describe a drawing revision in words she would not choose. The `standup` command in the partner-built Slack plugin, part of the GitHub repository anthropics/knowledge-work-plugins, ends with a review step.

Once Claude has found her messages, sorted them and laid them out under `*Done:*`, `*Doing:*` and `*Blockers:*`, the command tells it to present the standup to the user for review. From there Lucía has three options: she can edit the text, adjust it, or ask Claude to post it to a specific Slack channel. In the command's steps, posting appears as something the user asks for after seeing the draft.